**How to check Claude Code environment variables against the installed version**

Some Claude Code environment variables need a minimum release, and at least one has been retired. When a variable seems to do nothing, compare it with the installed version in three steps.

**1. Delete what was removed.** `CLAUDE_CODE_ENABLE_OPUS_4_7_FAST_MODE` was removed in v2.1.142, the release in which the fast mode default moved from Opus 4.6 to Opus 4.7.

**2. Compare minimum versions.**

| Variable set to `1` | Minimum version | Effect |
|---|---|---|
| `CLAUDE_CODE_ENABLE_TODO_TOOLS` | v2.1.233 | Task-tracking tools on every model |
| `CLAUDE_CODE_ENABLE_SHARE_BUNDLE` | v2.1.299 | `/share` saves locally |
| `CLAUDE_CODE_EVEN_MORE_DANGEROUSLY_SKIP_PERMISSIONS` | v2.1.311 | Dangerous `rm` commands run unprompted in `bypassPermissions` mode |
| `CLAUDE_CODE_EXPERIMENTAL_MCP_EVENTS` | v2.1.345 | MCP events turned on |

**3. Check each variable's other conditions.** A recent version alone is not enough.

Without `CLAUDE_CODE_ENABLE_TODO_TOOLS`, only certain models get task tracking by default. With it, `CLAUDE_CODE_ENABLE_TASKS` continues to decide between the Task tools and `TodoWrite`.

`CLAUDE_CODE_ENABLE_SHARE_BUNDLE` writes the `/share` report and the whole session transcript to an archive under `~/.claude/feedback-bundles/` in place of sending the report to Anthropic. It cannot restore `/share` when an organization's policy has turned the command off.

`CLAUDE_CODE_EVEN_MORE_DANGEROUSLY_SKIP_PERMISSIONS` counts only in the environment that launches Claude Code and is ignored in a settings `env` block. It takes away a safety prompt for destructive deletes, though the prompt stays on in some cases.

`CLAUDE_CODE_EXPERIMENTAL_MCP_EVENTS` is ignored when it appears in project or local settings.